**Breakouts (`02-breakouts/`)**

The breakouts are the second part of the Python Claude Agent SDK workshop in `anthropics/agent-sdk-workshop`, and they are stored in `02-breakouts/`. They supply pre-built libraries of tools and sub-agents. Attendees choose a use case and assemble those ready-made pieces into an agent for it. The skills this part teaches are composition, meaning the combining of existing tools and sub-agents, and prompt engineering.